Seeing results quickly matters most when you plan to iterate rapidly and want to catch a wrong turn near the start. For that you need low latency and a live view of Claude's work, with the ability to halt or change course early. Claude Code provides this through local sessions in a terminal, an IDE, or Claude Desktop; a cloud session, which runs on cloud infrastructure, has higher latency by comparison.